The MCP server behind a language school's lesson-planning assistant is moving to a different port, and the developer who inherited the Kubernetes deployment doesn't know which knobs exist. She has started reading running containers for clues.

Her deployment is the tunnel stack for MCP tunnels in Claude Enterprise, and its configuration consists of two things: proxy settings and chart values. The stack deploys on Kubernetes with Helm, and a Docker Compose setup for a Linux host is also available.

For her port change, the relevant component is `mcp-proxy`, the stack's proxy. It connects to your MCP servers at runtime, using the port and protocol configured in your routes. She should look up the proxy settings and chart values in Anthropic's configuration reference for Claude Enterprise tunnels, update the route, and make sure her network allows `mcp-proxy` to reach the new port.